Comparing a bond future's implied repo rate with market repo requires some figure for repo. The LSEG Financial Analytics Plugin's `/analyze-bond-basis` command has Claude use a proxy: the short-end rate of the yield curve in the future's currency. Claude then computes the implied repo rate and makes the comparison. The curve is obtained in two stages, list followed by calculate, from the tool `interest_rate_curve`.